**Seeding MongoDB without an embedding provider key**

No embedding provider key is needed to load the sample transactions and build the search indexes in the Claude Cookbook's MongoDB Atlas recipe for Claude Managed Agents. An embedding is the vector that `$vectorSearch` compares against a query vector, and here those vectors were computed in advance, so nothing has to be generated at seeding time. They are stored with the data in the recipe's seed fixture, which the Python notebook reads from `example_data/mongodb_on_cma/`.